`not_found_error`, returned with HTTP 404 for a model on Claude Models on Google Cloud (Anthropic managed), means that the Anthropic organization does not have access to that model. The remedy is to use another model. Model IDs on this platform are the Claude API's, such as `claude-opus-5-6` and `claude-sonnet-5-6`, written with no prefix and no `@` date separator.